Oscar Estrada, Senior AI Creative Technologist at HubSpot, builds documents in Claude Cowork from multiple inputs, including Slack messages, documents, Asana tasks and anything else that can be connected to Claude. What he finds most helpful, he said, is having Claude list its assumptions and ask any questions it needs before it builds the doc. When he creates a type of document multiple times, he usually makes a skill for it, which he said gets him over 80% of the way there.